A length limit error in Claude occurs when a message exceeds the maximum input length allowed. Its text is: "Your message will exceed the length limit for this chat. Try attaching fewer or smaller files or starting a new conversation." The error means that the message is too long, and it has to be shortened before it can be sent to Claude.